# Why Claude for Manufacturing refuses to guess a rate

A quote depends on commercial rates such as labor and burden, and a plant will sometimes not have supplied one. The Claude for Manufacturing plugin addresses this case in `secret-config.md`, which forbids its skills from inventing the missing rate or substituting a plausible industry figure. The prohibition goes further than use: a skill may not name an illustrative, typical or industry figure at all, whether as an example, as a range, or in order to explain why it would be wrong. The reasoning is practical. A benchmark mentioned only to be rejected is nonetheless on the page, and the number on the page is the one that gets used.

An estimate is still permitted when it comes from the plant. The plugin calls this a placeholder, and it separates a placeholder from an invented rate by asking who supplied the number. A placeholder was recorded by the plant at onboarding with a stated assumption, for instance "assumed from last year's budget". It is the plant's own best guess, and the plant has seen it. A "typical Midwest shop rate" that the model reaches for, or a figure looked up anywhere, belongs to nobody and is refused. Of the two kinds, only the placeholder prices anything.

When no rate exists in either route, meaning neither an environment variable nor the plant's rates file holds one, the skill blocks the line that needs it. It names the rate and both ways to set it, identifies the blocked lines, and quotes the remainder of the job. One rate has its own rule: if downtime cost per hour is missing from both routes, the `daily-production-report` skill prices scrap only and states plainly that downtime is unpriced.